On Windows, there is a way that Claude Code may trigger network requests to remote hosts without passing through its permission system, and the cause is WebDAV, which Microsoft has deprecated over security risks. Anthropic's recommendation has two parts: leave WebDAV disabled, and don't give Claude Code access to paths like `\\*`, since those may contain WebDAV subdirectories.